Sometimes no accused-product evidence exists to ground a function-way-result analysis, or no prosecution history is available. Claude is then told to state the problem openly and route the matter to `needs-evidence`, never skipping the doctrine of equivalents (DOE) silently. When the analysis can be done, it takes one paragraph on function, way and result, flags dedication-to-the-public and prosecution history estoppel risks for the element, and cites supporting evidence. This is the DOE candidacy row defined by the `/claim-chart` skill in Anthropic's litigation-legal plugin.